**Q: So during finalization in Clinical Trial Forecast, the simulation code is off limits, even if Claude needs more output from it?**

Correct. The skill's `sim_finalize.md` prompt, in the anthropics/life-sciences repository, says "Do NOT change the model" and treats the accepted `simulate.py` and `params.json` as frozen. Claude is told not to edit either file. When it needs extra per-simulation records, the prompt directs it to write a separate script, `finalize.py`. That script imports or re-runs the model using the same seed and the same number of simulations, which the prompt passes in as `n_sims={{n_sims}}`. The two accepted files stay as they were, and the added code lives in `finalize.py`.